**The `admin-user-sign-out-2026-10-08` beta header**

`admin-user-sign-out-2026-10-08` is the beta value that the Claude API requires on its Sign Out User endpoint, `POST /v1/organizations/users/{user_id}/sign_out`, which signs a member out of Claude everywhere. Every request must send it in the `anthropic-beta` header:

```
anthropic-beta: admin-user-sign-out-2026-10-08
```

A request that omits the header returns `400`. The endpoint is in beta for Claude Enterprise organizations.